**Q: When developers set up their own version of Hume's EVI, which AI model do they pick most often?**

Claude models were the top pick at the time of Anthropic's Hume AI case study. Developers had created hundreds of thousands of custom configurations of EVI, Hume's voice-to-voice AI platform, and Claude models accounted for 36% of all specified AI model selections. That share made Claude the most popular choice without being a majority. The case study's headline metrics also cite 36%, described there as users choosing Claude at a higher rate than any external LLM integrated with Hume's speech-language foundation model.